Injected instructions discovered in tool output call for cleanup of both the Claude conversation and its side effects. Review the tool calls that ran after the injected output appeared, and reverse those that require it. Delete the thinking blocks produced after that point. As for the output itself, swap the text for a brief note rather than deleting the whole block, since the `tool_use` that requested it cannot be left without its `tool_result`.